The shared executor in the anthropics/commerce-agents reference shopping and merchant agents is the component that all three execution paths use for tool calls. As a result, a trust-and-safety rule enforced inside a tool call holds on all three paths. The `commerce-trust-safety` skill of the commerce-builder plugin states this and points to `commerce-architecture` for the design. Its rule 13, on post-turn memory extraction, separately names the paths that it runs on.